**A shell command that Claude didn't run**

A GIS technician uses Cowork in Claude Desktop to reorganize folders of map data. He keeps Auto mode off. Partway through, he notices that one shell command was skipped, and he wonders whether something is broken, since he assumed that automatic checks belonged to Auto mode.

A change in Claude for Government release 2026.12.16.1 may explain it. That release changed Chat and Cowork to run a safety check on shell commands even when Auto mode is off. When the check flags a command, Claude skips it. The change applies on Claude Desktop 19.28495.0 or later.

On those versions, leaving Auto mode off doesn't take the check away. The technician can confirm his Claude Desktop version, look at which command was skipped, and verify whether the folder step that depended on it still needs doing.